A production scheduler hears that purchasing may replace a vendor whose parts failed. He starts pencilling in deliveries from the replacement for next week and asks whether that is realistic.

The claude-for-manufacturing plugin warns against that assumption in its supplier-caused flag contract, the handoff from `root-cause-capa` to `supplier-quote-request`. The last of the four ordered actions that `supplier-quote-request` takes on receiving the flag is to note requalification lead time. The reasoning is that an alternate supplier cannot just start shipping; it has to be qualified first. That delay is why the contract says starting early is the value of the alternate-source search. The step follows the approval check, the revision check against the ERP item master and the single-source risk flag. The scheduler should allow for the noted requalification lead time before counting on parts from the alternate.